Generated code is more useful when it fits both an existing codebase and what the designer intended. A Claude user whose designs live in Figma can look to the Figma MCP server for this, which the Claude marketplace lists as its Figma connector. The listing says the server brings Figma context in so that the code produced is high quality and matches codebase and design intent, and its tagline reads "Generate diagrams and better code from Figma context."